**The platform decides how to handle a 403 on a flagged message**

Where your organization runs determines the next move after the Safety Cases API answers a flagged message read with 403. Claude Platform has its own token-based fix. For the other two platforms, Claude Models on Google Cloud (Anthropic managed) and Claude Platform on AWS, the action is a full review of your configuration against every step of the access setup called "Get access".